**Q: If I hit "Allow once" on a Google Drive request, am I giving Claude ongoing permission?**

No. **Allow once** approves only the change Claude is asking about, and Claude asks again next time. If it requests approval to create a file through the Google Drive connector, read the request, select **Allow once**, and that one file creation goes ahead. Ongoing permission comes from other choices. **Always allow**, under the connector's **Tool permissions**, lets Claude use a tool without asking until you select **Needs approval** again. **Allow for all scheduled runs** lets later runs of a scheduled task use the tool without asking. In **Auto** permission mode, Claude can also skip the question unless an automated check flags the action as risky.